**Inner items: hashes or objects?**

*Ruby SDK, Claude structured outputs. Outer class contains an array of another class. What do the elements come back as?*

They come back as objects of your inner class. `message.parsed_output` returns an instance of the model class that you passed as the format, and nested models are instantiated as well.

```ruby
class FamousNumber < Anthropic::BaseModel
  required :value, Float
  optional :reason, String, doc: "why is this number mathematically significant?"
end

class Output < Anthropic::BaseModel
  required :numbers, Anthropic::ArrayOf[FamousNumber], min_items: 3, max_items: 5
end

message = client.messages.create(
  model: Anthropic::Model::CLAUDE_OPUS_5_6,
  max_tokens: 1024,
  messages: [{ role: "user", content: "give me some famous numbers" }],
  output_config: { format: Output }
)

message.parsed_output
# => #<Output numbers=[#<FamousNumber value=3.14159... reason="Pi is...">...]>
```

In this Claude Opus 5.6 example, the top level is an `Output`, and each entry in its `numbers` field is a `FamousNumber`.